**`PostToolUse` hook on `REPL`**

A `PostToolUse` hook that matches `REPL` checks or redacts what code returns in Code Mode, the experimental Claude Code feature in which Claude writes JavaScript that makes tool calls. `REPL` is the tool that runs that JavaScript. The hook also runs when background code finishes and when code throws an error. It has one gap: don't rely on it to hide a value in the input of a refused tool call, such as a Bash command. The `refusedCalls` field can repeat that input, and Claude reads it unchanged.